Starting with Claude Code v2.1.339, a user may see a plugin's command only after it has already run. This happens when the user types `/plugin install` with a git address like `owner/repo`, on its own or following `--marketplace`. It also happens with the `<plugin>@<marketplace>` form, whether typed or chosen from the suggestion list, provided the marketplace is the official one or is declared in managed settings, user settings, or a `--settings` file. The commands affected are a `command` source and the header-generating `headersHelper`.